An inventory agent on the Claude API might make several tool calls before it replies, and the app may want to tell users where things stand without exposing Claude's reasoning. Between those calls, Claude writes short notes covering its findings so far and its next step, and they fit a status line. These notes are called progress updates, and showing them leaves the reasoning hidden.